Some hand-written Claude API loops must keep going even after a response ends with `end_turn`. The reason is an outstanding tool call: it was acknowledged with `status: "running"`, and its result still has to be delivered, which a loop that had exited could not do. The beta tool runner in Anthropic's SDKs cannot be used here, as it lacks support for this kind of call. The feature that imposes both requirements is async tools.